**`throughput` and `okThroughput` in an MCP Inspector load test**

`throughput` is the MCP Inspector load-test summary field that reports completed calls per second, counting every call that completed whether it succeeded or failed. `okThroughput` reports the per-second rate of successful calls only. In the excerpt below, 23 of 41,210 calls failed, so the second figure sits slightly under the first.

```json
{
  "requests": 41210,
  "ok": 41187,
  "throughput": 1373.12,
  "okThroughput": 1372.35
}
```